mgdb, the Claude marketplace plugin for exploring proteins from genomes and metagenomes, combines data from several providers. Data from GTDB, SPIRE and Biohub's ESM Atlas is under the CC BY-SA 4.0 license, and some of the data comes from the DOE Joint Genome Institute. Where the origin of a result is known, mgdb displays the license or credit with it.